A contractor named Tomasz inherited a configuration file full of identifiers, some beginning with `plugin_` and some with `capp_`. He has to change which add-ons load for the marketing team's Claude Tag sessions and isn't sure which value belongs in the URL.

He is calling Update Bundle Plugins, a beta Claude Tag endpoint of the Claude API that replaces the Plugins held by a Bundle. Its one path parameter, `bundle_id`, is a string that identifies the Bundle, and Bundle identifiers start with `capp_`. A filled-in request line looks like this:

```
POST /v1/organizations/claude_tag/bundles/capp_011CZkZjLP1cWxj5EtMmdgbq/plugins
```

The `plugin_` values in his file identify Plugins. Those go in the request body, inside the `plugin_ids` array. The prefix alone tells him where each value goes: `capp_` in the path, `plugin_` in the body.